One customer of a server-log summarizer connected its Claude organization without trouble, yet every request charged to it is refused. Other customers work, so the developer suspects a bug in that account's record. The customer later mentions that its Claude usage is billed through the Azure marketplace.

That explains the failures. Linked billing, a beta feature of Claude Platform OAuth, can't charge organizations billed through a cloud marketplace: AWS, Google Cloud, or Azure. Such an organization is refused either when it tries to link or on every request billed to it, so a completed link doesn't show that it can be billed.

Only organizations that pay Anthropic directly, through prepaid credits or invoiced billing, are eligible. The developer can serve this customer by paying for its requests:

```json
"billing_policy": { "bill_to": "self" }
```

Requests that send `billing_policy` need the `user-profiles-billing-2026-10-01` beta header.